# Forward the message or paste the link? Choosing a handoff for Claude Tag

Work often starts in Slack before anyone involves Claude Tag, the Claude that responds to `@Claude` in Slack channels. There are two ways to hand over something that already exists.

**Forward when the task is in an existing message.** A bug report or a request from a colleague can be forwarded to a channel that Claude is in. Claude reads the forwarded message, so there is nothing to retype. Use the note that you attach to name the deliverable and to say what should happen if that deliverable isn't possible:

```text
@Claude investigate this. If it's something we can fix, open a draft PR; if not, post who owns it and why it's theirs.
```

Because this note covers both branches, you receive something useful in either case: a draft pull request, or the owner and the reason.

**Paste the thread's link when the discussion is too long to forward.** Where you paste it matters. Claude does the work in the thread that contains the pasted link, not in the thread that the link points to. It uses the connections of the channel where you pasted the link, and that channel can see the result.

**Check access before choosing a link.**

| Linked thread is in | Claude can read it when |
| :- | :- |
| A public channel | Claude is a member of that channel |
| A private channel | Claude is working from inside that same channel |

If Claude reports that it can't read the link, run `/invite @Claude` in the linked public channel, or forward the messages instead.